# Messages that begin `Claude Code can't start:` about models

Two Claude Code configuration warnings share this opening, and both trace back to the organization:

- `Claude Code can't start: your organization's managed settings block the default model`
- `Claude Code can't start: your organization allows only the models listed in "availableModels"`

The first appears when managed settings block the default model. The second appears when the organization permits only the models named in `availableModels`. In both cases Claude Code refuses to start.